A product manager drafting requirements for a support bot is stuck on what "good enough" should mean beyond polite replies. She looks at what StubHub, the ticket marketplace, asked of a model. Timothy Addison, StubHub's Engineering Org Chief of Staff, listed three needs in Anthropic's case study: "We needed an AI model that could understand complex customer requests, pull the right information from our internal systems instantly, and deliver resolutions that match our human agents' quality." The case study says that in StubHub's testing of multiple models, Claude stood apart for two abilities. It understood nuanced customer intent, and it retrieved the relevant internal policies and context in real time. Addison's list gives the product manager three headings for her draft: comprehension, retrieval and resolution quality.